Tobias copied a request template from another internal script to fetch an eligibility list file. The template sets authorization and an API version and nothing more, and he asks a colleague whether anything is missing before he ships it.

One header is missing. The Claude API's Download Eligibility List endpoint, `GET /v1/user_profiles/eligibility_lists/{eligibility_list_id}/content`, is in beta, and requests to it must send `platform-efs-attestation-2026-11-05` in the `anthropic-beta` header. With curl, Tobias adds this line:

```bash
-H 'anthropic-beta: platform-efs-attestation-2026-11-05'
```

The `anthropic-beta` header is typed as an optional array of beta names, yet for this endpoint the value is required. The same header line appears in the requests for the Claude API, for Claude Platform on AWS and for Google Cloud (Anthropic managed). The header does not replace approval: only platforms that Anthropic has approved for this can make the call.